# Questions and answers: missing files and artifacts in the Compliance API

These answers cover 404 `not_found_error` responses that Anthropic's Compliance API returns for files and artifacts from claude.ai chats. The Activity Feed is the record of events served by `GET /v1/compliance/activities`.

**Why does the error show an identifier I never sent?**
For a `claude_file_...` ID, the message takes the form `File not found: <UUID>`, using the file's underlying UUID. The file endpoints and the generated-file endpoints both word it that way. It means that the file was deleted or that no organization readable by your key has that ID.

**My file returns 404, but the feed shows no `claude_file_deleted` activity. How can that be?**
The file may have been deleted along with its chat, and such files get no deletion activity of their own. When reconciling a `claude_file_...` ID, review recent `claude_file_uploaded` and `claude_file_deleted` activities, then look for the chat's `claude_chat_deleted` activity as well.

**What if that chat activity is missing too?**
Its absence settles nothing. Chats removed by your organization's retention policy generate no `claude_chat_deleted` entry.

**When should a `claude_gen_file_...` or `claude_artifact_version_...` ID leave my queue?**
Use Get chat messages on the chat that produced it. Drop the ID if the chat has `deleted_at` populated or if a `claude_chat_deleted` activity names that chat, since the content is gone.

**The chat is not deleted. Where is the generated file?**
Compare the ID with the `generated_files` and `artifacts` arrays on the chat's messages. If the file no longer appears, it might have been deleted separately from the chat.